**Finding files returned by a backgrounded MCP tool**

An MCP tool can return files by reference, each with a `uri` and a `name`. When Claude Code has moved the call to the background, those references reach a TypeScript Agent SDK app on the `completed` task notification, capped at 50 links and 64 KiB like `tool_use_result.resourceLinks`. Nothing is listed for results without links or for tasks other than MCP tool calls. On Agent SDK v0.3.257 or later, look for the `SDKMcpResourceLink` entries in the `resource_links` field of `SDKTaskNotificationMessage`.

```typescript
function uris(message: SDKTaskNotificationMessage) {
  if (message.status !== "completed") return [];
  return (message.resource_links ?? []).map((link) => link.uri);
}
```